**Two steps to get a line into the terminal transcript**

Getting a mod's own line into the Claude Code terminal transcript involves one step to place it and another to draw it. Placing happens through `$.ui.place`, which takes an `id` for the row and requires Claude Code v2.1.314 or later. Drawing happens in a hook for `ui.render`, the event fired whenever Claude Code is about to draw a spot that mods can fill. The spot for these rows is the render site named `Placed`, selected in JavaScript with `{ component: 'Placed' }`.